**Q: My wrapper script passes `--cursor` on every MCP Inspector CLI call, on the theory that methods ignore flags they don't use. `tools/list` exits with 1. What's wrong?**

The theory is wrong: the MCP Inspector CLI doesn't silently ignore these flags. Each method-specific flag, such as `--tool-name`, `--uri`, `--cursor`, `--event-name` or `--log-level`, applies only to the methods that take it. Giving one to any other method is a usage error with exit code `1`, and the error names the methods the flag belongs to.

```bash
# Fails with exit 1
mcp-inspector --cli node build/index.js --cursor abc --method tools/list
```

This command fails instead of returning the first page every time. Change the wrapper to add `--cursor` only for methods that accept it, such as `resources/directory/read` and `events/poll`.